**Our test command gets denied during the Claude Security GitHub Action run, and the tests also need `NODE_ENV`. How do I fix both?**

When auto mode's classifier denies a test command, add an allow rule through `claude_args`, the input whose arguments are passed to Claude Code after the action's own. Not every rule survives: Claude Code drops some, such as `Bash(npm run:*)`.

For the variable, put its name in `scan_variables`, which names additional job variables for the scan and accepts names separated by spaces or line breaks. Never name a secret there.

```yaml
        with:
          claude_args: --allowedTools "Bash(npm test:*)"
          scan_variables: NODE_ENV
```